Preserved thinking, which determines the earlier thinking blocks a supported Claude model can use, treats a change of account or cloud platform the same way as a change of model. The instruction is to continue sending the complete history. Two products carry an added caution: in Claude Code and in the Claude Agent SDK, a conversation that comes from another organization can receive a 403 error.